**Q: Our Linux servers already have Claude Code managed settings. Will the read-only folders from Claude Desktop still work in SSH remote sessions?**

Only partly, unless those settings opt in. On a Linux or macOS host with its own Claude Code managed settings, Claude Code ignores the rules for `allowedWorkspaceFolders` entries with `mode` set to `ro`, along with the sandbox settings that come with them, unless the host's settings set `parentSettingsBehavior` to `"merge"`. Where the rules are ignored, Claude Desktop 18.19841.0 or later applies `mode` to Claude's file tools only. Merging doesn't hand over full control: the host's own values still win where the two differ, so `sandbox.enabled` set to `false` on the host leaves shell commands unsandboxed.